**The `signal` request option**

`signal` is a request option in the Anthropic TypeScript SDK (anthropic-sdk-typescript), meaning an option passed with an individual request. Client support for passing it was added in version 0.5.5, released on 2023-07-13, and it was the only feature in that release. Version 0.5.8 (2023-07-22) then made streaming requests throw an error immediately when the signal passed in was already aborted.